An engineering manager wonders whether her team's weekly shift summary reflects only the pager, or whether it also catches a quiet revert and an alert nobody discussed.

In Anthropic's On-Call Kit, the `handoff` skill tells Claude to sweep every capability in `STACK.md`, the generated file that maps each capability to the tool the channel has connected. The shift window defaults to the week since the last handoff. The sweep covers:

- `pager`: every page and incident, with state, severity and resolution
- `alert-channels`: what fired, what people said, what never got a thread
- `code`: merges/PRs touching on-call-relevant paths, reverts, deploys
- `metrics`: week-over-week trend of the health signals in `ONCALL.md`

Beyond those four, the skill has Claude read every `lessons.md` entry appended during the shift and each incident record's history over the window.